**My self-hosted Managed Agents session has a memory store attached and runs without complaint, but the agent finds nothing in the store's directory. I'm using `ant beta:worker poll`. What's wrong?**

The `ant` CLI worker does not mount memory stores. A session that attaches one still runs, but the agent finds nothing at `/mnt/memory/<store-name>/` and nothing syncs back.

You can keep the CLI as the poller by splitting the roles. Leave `ant beta:worker poll --on-work` on the host, where your script starts a sandbox per session. Inside that sandbox, run the SDK worker's `EnvironmentWorker.handle_item()` (Python spelling), which services one already-claimed work item. It needs no arguments there, because it falls back to environment variables such as `ANTHROPIC_WORK_ID`, `ANTHROPIC_SESSION_ID` and `ANTHROPIC_WORK_SECRET`. Memory stores also require Linux or macOS with a writable `/mnt/memory`.